A car-parts retailer asked for quicker fitment answers from its Claude API assistant. The developer made several changes that add nothing to the bill, then tested a faster configuration that costs more per task. His slide shows only that last configuration, since it has the best time.

The slide leads with the paid lever, meaning the change that buys speed with money, and it hides what the other changes did. Their contribution is visible only when two results stand side by side: the best at no more than today's cost, and the best within the retailer's cost limit. Each shows seconds, quality, cost per task and the number of runs behind it. The first result reveals what the changes give with no money added, and the gap between the two is what the extra dollars buy. He recommends one, says what would change the choice, and the retailer decides.